**A dashboard that shows costs a hundred times too high**

After wiring a spend chart to his university's Claude Enterprise data, Diego sees one researcher apparently spending thousands of dollars. His script reads the number as dollars, and the unit is wrong.

In each row of the legacy Get Per-User Cost report (`GET /v1/organizations/analytics/user_cost_report`), `amount` is a string expressed in fractional cents, so `"4250.5"` means $42.505. It is the cost after discounts and before credits. The companion field `list_amount` is the list-price amount before discounts, also a string in fractional cents. The `currency` field is currently always `"USD"`.

Diego's fix is to parse each string as a decimal number and divide by 100. He charts `amount` for discounted cost and `list_amount` for list price. The endpoint requires a Claude Enterprise plan and a key with the `read:analytics` scope; new integrations should call `GET /v1/organizations/analytics/cost` instead.